Code Review for Claude Code, in the generally available version announced on October 15, 2026, finds more of the bugs that matter, according to Anthropic. The company describes its findings, meaning the issues it reports on a pull request, as clear and concise. A finding states three things in a few sentences: the problem, what triggers it, and the fix.